**Q: This is my first protocol, and I'm using the template from Anthropic's clinical-trial-protocol skill. Where do I explain what we tell the people enrolled when something goes wrong or a procedure turns up something incidental?**

That belongs in 8.3.7, Reporting Events to Participants, of `FDA-Clinical-Protocol-Template.md` in the anthropics/healthcare repository. Describe how participants will be informed about adverse events (AEs), serious adverse events (SAEs) and study-related results, on an individual or aggregate level. The template also asks for your plans for detecting and managing incidental findings associated with study procedures. If none of this applies to your trial, keep the 8.3.7 heading and note it as not applicable.